The PHP SDK tool runner is a beta helper that drives the Claude API tool-use loop. It does not currently expose tool results before appending them to the conversation. When a tool's `run` closure throws, the runner catches the exception and automatically sends it to Claude as a tool result with `is_error: true`. Applications that must inspect or replace that error content use the manual `pushMessages()` pattern.